A file action performed in the Claude Console may not show up in Google Cloud's logs for Claude Models on Google Cloud (Anthropic managed). Full Files API coverage there uses two sources: enable Data Access logs in Cloud Audit Logs for requests, and turn on the Compliance API to see Console actions in its Activity Feed. On Claude Platform on AWS, the provider log to switch on is AWS CloudTrail data events.